An operations engineer at a food delivery company wrote a runbook that says to request a new token whenever installation of the MCP tunnel for Claude Enterprise fails. Several errors from the setup component need a different response, so the runbook should branch on what appears with `init failed` in the log.

| Status or message | Action |
| --- | --- |
| 503 | Keep the same token and run setup again later. |
| `it has no credential` | Run setup with a new token. |
| 400 for a disabled or revoked customer-managed encryption key | Have the key turned back on, then run setup again. |
| 400 for the organization's configuration | Contact the Anthropic account team. |

Of these four, only `it has no credential` matches the engineer's original rule. On a Helm install named `mcp-tunnel`, the log comes from `kubectl -n mcp-tunnel logs job/mcp-tunnel-setup`.